The Agent SDK Development Plugin, which creates and verifies Claude Agent SDK applications in Python and TypeScript, is included in the Claude Code repository, according to its README. The installation instructions there have two points. The user ensures that Claude Code is installed, and the plugin's commands and agents, such as `/new-sdk-app` and the two verifier agents, are then automatically available.